Twenty minutes into an outage at the cloud service that stores its encryption key, a quiz generator for schoolteachers is still producing questions. The developer wonders whether the incident can be ignored.

It can't be ignored for long. The app's Claude Platform workspace has a customer-managed key (CMEK) attached, meaning that Anthropic encrypts its data with a key held in AWS KMS, Google Cloud KMS, or Azure Key Vault. Access to such keys comes through Enterprise Frontier Safeguards (beta) or Enterprise Data Controls. When the key management service can't be reached, requests can keep succeeding for up to an hour. After that, requests to the workspace fail.

The working quizzes only show that the app is inside that window, which may be shorter than a full hour. The fix is to restore access to the key management service, and the developer should start on it now.